**Where to find the order of steps for Zoom Contact Center on iOS**

A developer adding Zoom Contact Center to an iOS app has to set up a context, start a service, forward app state changes to the SDK, handle rejoin links and end engagements afterward. Those five stages are laid out step by step in `sdk-lifecycle.md`, titled "iOS SDK Lifecycle". That document belongs to the contact-center skill of the Zoom plugin for Claude, a partner-built plugin kept under `partner-built/zoom-plugin` in the GitHub repository `anthropics/knowledge-work-plugins`.